**The step "Create the sandboxes' namespace and certificate" as a renewal procedure**

"Create the sandboxes' namespace and certificate" is a step in the Kubernetes install of self-hosted Claude Managed Agents, and it is also where certificate renewal starts. To renew the dispatcher's certificate, which is valid for 825 days, repeat that step's `openssl` command and then the two `kubectl` commands that follow it. Finish by restarting the dispatcher, the component in the namespace `cma` that assigns a sandbox pod to each session:

```bash
kubectl -n cma rollout restart deployment/cma-dispatcher
```